"I'm going camping next month, what do I need?" writes a nurse on her break. She has not said how many people are coming or what she can spend, and she has no time for a questionnaire.

Anthropic's commerce-agents repository handles this in the shopping agent's `planning-goals` skill. It names five facts that shape a plan: the goal, who it involves, where it happens, when it must be ready, and the budget. Claude is told to take whichever of these the request and the customer profile it was given already supply. For each one still missing, it builds on a stated round-number assumption, such as "sized for two" or "no budget given, so mid-range picks". Because the assumption is stated openly, the nurse can correct it in a word, for example by answering "four".